One attempt per task, 3 runs for every model-and-effort setting, and the Messages API with adaptive thinking throughout: that was the protocol Anthropic followed on November 3, 2026, to measure Claude models as research agents. The sample had 50 tasks, evenly divided between Chinese and English, with every theme represented. It came from a larger pool of 132 tasks in 22 domains whose answers are checked against expert-derived binary rubrics. That pool is the benchmark called DeepResearch Bench II.